**Q: I run a small sales team on Nutshell, and my understanding is that hooking it up to Claude only gets me contact lookups. I'd love to use it before calls and for checking how the team is doing, but I assume that's out of reach?**

Contact lookup is only one part of it. According to the Nutshell CRM listing on the Claude marketplace, connecting your Nutshell account to Claude lets you do four kinds of things: ask questions about your pipeline, look up contacts, track leads, and surface sales insights. Both of the uses you mention appear in the listing's own examples, which name prepping for a call, reviewing team performance, and checking deal status. The listing also says this works "without leaving your AI tool," meaning you ask from the Claude conversation itself.